Two nearly identical download functions sit in a bookstore chain's tooling repository, one for blocks of log hashes and one for blocks of stored log records. Each has its own URL builder and error table, and a reviewer wonders whether they can be merged.

They can. In the Access Transparency transparency log (beta), served by the Compliance API, hash tiles (`/v1/compliance/transparency_log/tile/{level}/{index}`) and entry bundles (`/v1/compliance/transparency_log/tile/entries/{index}`) use the same addressing, which follows the C2SP tlog-tiles specification exactly. That includes the `x001/234` index form for large trees and the `.p/{width}` suffix for partial tiles, those not yet filled.

Errors match too:

- `400` means a malformed `level`, `index` or partial-tile width.
- `404` is returned for a position beyond the current tree size.

One caution for the shared handler: a partial form can also return `404` after its tile fills, and the client then falls back to the full tile.